A mobile app team generates release notes with the Claude API from its build pipeline. Only builds of the main branch should get access, and the pipeline's signed tokens record the branch in a top-level field called `ref`.

In Workload Identity Federation (WIF), which exchanges a JWT for an Anthropic access token, the `claims` matcher in a federation rule's `match` block fits this need. It is a map from string to string: each key is a top-level claim name, and each value is the exact string required.

```json
{
  "claims": {
    "ref": "refs/heads/main"
  }
}
```

Suppose the team later wants to test a boolean flag, a number, a list, a map or a value nested inside another object. Those cases belong in the `condition` matcher, which takes a Common Expression Language (CEL) expression that must evaluate to `true`. The `claims` matcher covers top-level exact strings.